A financial advisor who runs a small practice in a suburban office already uses Claude during the working day. She wonders whether an investment firm has built something she can plug into it, aimed at people in her line of work. One answer is Invesco for Advisors, a plugin listed in the Claude marketplace. Its listing describes it in one line: "Tools to help solve your investing and business challenges." That wording covers both sides of her job, the investment decisions and the running of the practice. To get it, she opens the listing at claude.com/marketplace/plugins/invesco-for-advisors and selects "Add to Claude," a link that opens in a new tab.